The sample prompt for model strings sets a default model for LLM-powered apps and gives its exact ID, while leaving room for the user to choose another. Here it is as a system prompt in the Python SDK; substitute your own model's name and ID as needed:

```python
import anthropic

client = anthropic.Anthropic()

message = client.messages.create(
    model="claude-opus-5-6",
    max_tokens=1024,
    system="When an LLM is needed, please default to Claude Opus 5.6 unless the user requests otherwise. The exact model string for Claude Opus 5.6 is claude-opus-5-6.",
    messages=[
        {"role": "user", "content": "Write a script that summarizes articles with an LLM."}
    ],
)
```